**What is SEP-3398? I keep seeing the number in MCP discussions.**

SEP-3398, titled "Release Cycle Updates", is a proposal for the Model Context Protocol (MCP) that establishes a predictable release cycle for the MCP specification. Its type is Process. Kurtis Van Gent wrote it and also sponsored it on behalf of the Core Maintainers. The proposal was created on 2026-09-17 and accepted on 2026-10-14, its status is Accepted, and it was submitted as pull request #3398 in the modelcontextprotocol/modelcontextprotocol repository on GitHub. The Core Maintainers established the proposed process during a Core Maintainer Day at MCPCon Europe, and SEP-3398 formalized it.